**Which model `opusplan` runs in each phase**

A Claude Code session on the `opusplan` alias changes model depending on whether Plan Mode is on, and each phase is configured separately. While Plan Mode is active, the session runs the model named in `ANTHROPIC_DEFAULT_OPUS_MODEL`, the environment variable that also defines the plain `opus` alias. Outside Plan Mode, it runs the model named in `ANTHROPIC_DEFAULT_SONNET_MODEL`, which likewise defines the plain `sonnet` alias.